**Q: I'd rather click than script. Attaching a memory store to a Claude Managed Agents session can only be done from the CLI, can't it?**

It can also be done in the Console at platform.claude.com. While creating a session, add a memory resource and fill in three settings: Memory store, Access and Instructions. A memory store is a persistent store that the agent can read from and write to across sessions. In Anthropic's "Agents that remember" workshop from Code with Claude 2026, the Memory store is `cwc-memory`, Access is Read & write, and Instructions is "Track which CwC sessions I have attended, resource links I mention, and anything I flag to follow up on." The workshop attaches that same resource to both its write session and its recall session.